**What the per-minute failure number counts**

A boutique hotel group's developer wrote an on-call rule for the server that approves staff prompts to Claude: if the failure rate climbs, assume checking has been shut off. During a flaky network hour the rate climbed, yet nothing had shut off.

The rule mixes two readings from the Inference hooks settings page in claude.ai (Claude Enterprise only). **Failures per minute** is the average of webhook failures over the last 2 minutes, and every failure goes into it. That includes network and DNS errors, which never trip the circuit breaker, the mechanism that stops enforcement after sustained failures attributable to your AI security server.

**Circuit breaker tripped** is the field that shows when the breaker last tripped, if it ever has. It can stay empty beside a high failure rate. Split the rule in two: investigate a high rate, and read the breaker field to learn about trips.